The Claude Compliance API gives an organization programmatic access to two kinds of data: conversation content and activity events. It is the foundation for every one of the 28 security and compliance integrations that Anthropic announced for Claude, including those that were in preview or coming soon at the time. Conversation content comes from Claude Enterprise, while activity events span Claude Enterprise and the Claude Platform.